**`/ide`, `/clear`, `/compact` and `/rewind` confirmation order**

`/ide` asks a question before stopping auto-connect, and `/clear`, `/compact` and `/rewind` ask one when run in a subagent's view. Claude Code 2.1.331, released November 23, 2026, changed these questions to list Yes first. The selection continued to start on No, and as a result pressing Down then Enter now answered No.